Some Chatway conversations need a person's help and have to reach the correct support agent. For helpdesk routing, ticket assignment, live chat handoffs and support escalations, the WooCommerce Customer Support by Chatway plugin for Claude provides a skill that picks out those conversations and directs each to the right agent. The skill is named `chatway-smart-routing`.